**I've modeled alternatives by hand for years. Why would I want a skill to generate variants for me?**

The argument made by the design-space-explore skill in Claude for Manufacturing is about sample size. Modeling one design at a time by hand means evaluating three to five options and picking the best of a small set. The skill instead generates many variants at once, and it does so directly in the CAD tool the engineer already has open, which is Autodesk Fusion on the desktop. You supply the existing model, the parameters to vary and their ranges, and you approve the variant count before the batch runs. Evaluating the variants remains the job of an analysis tool or a person.